Before approving an hour and a half away from sprint work, Gareth's director asks him a blunt question: what will you have in hand afterward? Gareth, a full-stack developer, wants a concrete answer.

Anthropic lists four things that attendees of its Claude Code, Level 2 workshop leave with. First is their own project specced, with its first piece built, tested and in a reviewed pull request. Second is a REVIEW.md and automated code review on every pull request. Third is a scheduled run that has work waiting for them each morning. Fourth is their next project to hand off, plus one measure to track for 30 days. Gareth forwards those four items, noting that they are Anthropic's stated outcomes for the free 90-minute session.